**I updated my reviewer agent, but my lead agent still behaves like it's calling the old one. Is there a cache?**

It isn't a cache; it's version pinning. In Claude Managed Agents (beta, header `managed-agents-2026-04-01`), a lead agent names the saved agents it can hand work to in the `predefined_agents` lists under `subagents` and `workflows` in its `multiagent` block. The lead's configuration, those lists included, is snapshotted at the moment the lead is created or updated. Each referenced agent is fixed at the version resolved then, and later edits to its definition don't reach the lead. Your lead is still calling the reviewer version that was resolved when its list was last sent. To move it forward, update the lead agent so that its list references the newer reviewer version.